**A two-month migration window in autumn 2024**

About two months separated a notice that Anthropic sent to developers on September 4, 2024, from the retirement it announced, which took effect on November 6, 2024. The models concerned were Claude 1 (`claude-1.0` through `claude-1.3`) and Claude Instant (`claude-instant-1.0` through `claude-instant-1.2`). Since the later date, Claude API requests to them have failed. Partner-operated platforms such as Amazon Bedrock follow schedules of their own.